The ci-review skill of the Claude Security plugin for Claude Code suggests patches only when two conditions hold. First, `suggest_patches` must be `true` in the probe file `.git/claude-security-probe.json`. Second, no finding's `cwe_id` or `other_cwe_ids` may hold CWE-798, CWE-259, CWE-321 or CWE-671. If one of those CWE ids is present, the review shows no finding's text and no fix, and the skill also skips the step that explains the findings.